**Runbook: an escalation ladder for an agent that needs more capability**

Climb one rung at a time and stop when your own evals pass. Effort is the setting for how much a model thinks, with levels such as `low`, `medium`, `high` and `xhigh`.

**Rung 1: the newest Claude Opus model at default effort.** This is the starting point for most agent workloads, and it should be measured on your workload. For Claude Opus 5.5 the default is `medium`. On the 463 of 478 problems in Anthropic's SWE-bench Pro subset whose reference solutions also pass with no network access, it solved 93.1% at $0.22 USD per solved task.

**Rung 2: Claude Opus 5.5 at `high`.** The same problems came out at 95.5% and $0.30 USD. That beats Claude Fable 5.2 at `low` (94.6%, $0.39 USD) on price at a similar pass rate.

**Rung 3: Claude Opus 5.5 at `xhigh`.** It reached 96.5% for $0.75 USD per solved task. Claude Fable 5.2 at `high`, its Messages API default, reached 96.3% for $1.39 USD, so Opus 5.5 was level for a little over half the cost.

**Rung 4: Claude Fable 5.2.** Choose it for demanding reasoning and long-horizon agentic work, or when evals on the newest Opus at higher effort still fall short. It has data retention requirements, so check those before trying it. For a sense of the step, Anthropic's internal agentic-coding benchmark, with both models at `medium`, scored Fable 5.2 at 88.9% (a single run) for $1.34 USD per attempt and Opus 5.5 at 86.6% for $0.84 USD per attempt.

Scores on the SWE-bench Pro subset are not comparable to the public leaderboard.